Getting proven go-to-market workflows to run on their own, rather than when a slash command or scheduled report triggers them, was the aim behind OpusClip's plan for proactive agents. The revenue team, which builds with Claude Code, had "already validated the workflows" and now wanted "them running continuously." Those words came from Franz-Josef Schrepf, the AI video clipping company's Head of Enterprise Revenue and Partnerships.